**Q: CRM isn't hooked up. What happens to the estate brief?**

The brief still gets written. When the CRM read returns `NOT CONNECTED`, the estate-and-tax-brief skill in Anthropic's Claude for Financial Advisors plugin applies its Connector Placeholder Convention, the rule for an unreachable system. Claude is told to put this sentence in the Since We Last Met section, along with a "— pending [system]" marker:

"This is where I'd pull [household]'s last meeting notes and action items from [system], but it isn't connected in this session"

Claude then carries on to Steps 2–4 (the estate plan, the tax look-back and the accounts) and writes the brief with that section pending. If the advisor has already supplied a summary or their own notes, the recap is built from those instead.